A release engineer at a publishing house is puzzled. His pipeline has uploaded three new builds of the editors' style-checking Plugin, each upload was stored, and editors still get the build from a month ago, when a colleague rolled back.

That rollback explains it. In the Claude Plugins API, available only to Claude Enterprise organizations without HIPAA readiness enabled, the Update Plugin endpoint (`POST /v1/organizations/plugins/{plugin_id}`) pins the served version, meaning the version that members receive. After pinning, uploads through the Plugins API are stored but no longer change what is served. To serve one of the newer builds, he passes its ID as `served_version_id` to the same endpoint.

He cannot remove the pin: pinning cannot currently be undone, either through the API or in claude.ai. The pin also has an exception, because a version from claude.ai might still change what is served.